When a Claude for Government organization permits both the web app import and export and import between computers, Claude Desktop asks which kind of import you want. Pick the **From the web** row for data in Claude for Government Web, or the **From another computer** row if you have a zip file. In Claude Desktop 6.6395.0 or later, the import dialog opens on this step, headed **Choose where to import from**.